An IT helpdesk technician, Samuel, gets a worried message from an office administrator. She started a task in Claude and saw an unfamiliar notice instead of results. She attached a screenshot and asked whether she should reinstall the app or report an outage.

The screenshot shows the words "Setting up Claude's workspace." This message can appear when someone starts Claude Cowork, the feature on paid Claude plans that lets Claude execute complex, multi-step tasks. The message is expected. It indicates that Cowork is updating to the most recent version in order to apply fixes and improvements.

Samuel replies that the notice does not signal an error. He also adds a line to his helpdesk notes: when Cowork displays "Setting up Claude's workspace" at startup, it is updating itself to the latest version.